A Python developer writing a podcast-transcript summarizer has a long chain of nested conditionals for sorting the agent's progress messages and wants something easier to read. With Claude Managed Agents (beta), the Python SDK exposes a session's event stream as a context manager that is iterated synchronously: a `with` block opens it and an ordinary `for` loop reads it. Dispatch fits `match event.type`, and a guard on a case adds a condition, such as running a custom tool (a function the client executes) only when permission is `"allow"`.

```python
with client.beta.sessions.events.stream(session.id) as stream:
    for event in stream:
        match event.type:
            case "agent.custom_tool_use" if event.evaluated_permission == "allow":
                result = call_tool(event.name, event.input)
            case "session.status_terminated":
                break
```

`call_tool()` is the developer's function. A full loop sends its task inside the `with` block before iterating, and returns `result` in a `user.custom_tool_result` event.